**How do I delete the default workspace in Claude Platform?**

*We've created proper workspaces for everything, so the default one is clutter. If deleting isn't possible, I'd settle for archiving it or giving it a better name.*

None of those three is allowed. Every Claude Platform organization has a default workspace, and it cannot be deleted, archived or renamed. The Update Workspace endpoint accepts the default workspace's `wrkspc_` ID but rejects a new name for it.

Leaving it in place doesn't use up your allowance, because the default workspace isn't counted toward the default limit of 1,000 workspaces per organization. The List Workspaces endpoint also omits it unless you pass `include_default=true`. It has no member list of its own; access follows each member's organization role.